Reviewing the rollup rules that are pending in a TRES Finance organization starts with the GraphQL query `subTransactionRollupRule(status: "Pending", limit: 50)`. Its status values are written in title case (`"Pending"`, `"Active"`, `"Disabled"`). When `totalCount` comes back as 0, Claude is instructed to reply "No pending rollup requests in this org" and go no further; otherwise each rule is reviewed and given a findings summary. This standalone review, which also covers a rule that someone submitted, is Mode B of `tres-rollup-review`, a skill in the TRES Finance plugin for Claude Code.